To pick up where an earlier period of work left off, an always-on agent needs a record of what is finished and what remains on each ongoing task, plus a record of the user's role, preferences, and corrections. Anthropic's "Building always-on agents" calls these records task progress and user notes. Each task gets its own progress file, and a single notes file can be divided into several small ones as it expands. Where there are multiple files like this, a run starts by loading just an index, and the agent opens a specific file only when more detail is required.